**Can we delete one Claude Tag conversation without disconnecting the whole workspace?**

*We'd like to get rid of a single session's record on Anthropic's side. I can't find a button for it anywhere in admin settings.*

You can, if your organization is on the Enterprise plan and has the Compliance API enabled. A session is Claude Tag's stored record of work in a Slack thread, channel, or direct message, and the Compliance API lets you delete one by its ID, transcript included. You didn't miss a button: neither Slack nor the Claude admin settings offers a control for removing one thread's transcript alone. Keep in mind that the endpoint for deleting sessions is in beta.